**Who on my team is allowed to edit our Claude OpenTelemetry destinations? One of our engineers says he can look at them but can't change anything.**

That matches the developer role. A destination is the setting that tells the Claude API where to send OpenTelemetry spans, and in a Claude Console organization, only the admin role can add or change one. People with the developer role can view destinations. Your engineer either needs the admin role or has to pass the change to someone who holds it. If your team uses Claude Platform on AWS, note the sign-in path too: users reach the Claude Console by signing in through the AWS Console.